Style Guide Compliance is the mechanical check within `brand-review`, a skill in Anthropic's Marketing plugin, and it runs when brand guidelines are configured. It covers grammar and punctuation according to the style guide, with the Oxford comma and title case versus sentence case given as examples. It also covers formatting conventions for headers, lists and emphasis, the formatting of numbers and dates, and whether acronyms are defined on first use.